To learn how tools work with Claude step by step, a developer can follow a run of lessons in the Claude Academy course Claude with Amazon Bedrock. Early lessons deal with tool functions and JSON Schema for tools, then handling tool use responses, running the functions and sending the results. Later ones take up multi-turn conversations with tools, multiple tools, batch tool use, structured data with tools, flexible tool extraction and the text editor tool. The course groups all of them under "Tool use".